# Design note: selecting an authorization server for an HTTP MCP server

**Decision.** Adopt an existing identity provider or authorization server product. In MCP authorization the MCP server is an OAuth resource server, which validates access tokens and does not issue them. Client registration takes place between the MCP client and the authorization server, so the MCP server carries no registration code.

**Criteria for each candidate product**

*Audience.* The MCP server must turn away any token that was issued for something else. Clients send a `resource` parameter set to the MCP server's URL, and that value should end up as the token's audience, the `aud` claim in a JWT. Certain products need a setting for this, or attach the audience to a scope.

*Metadata.* The product must publish metadata through RFC 8414 or OpenID Connect Discovery, and that metadata must list `code_challenge_methods_supported`. Fetch the live document to confirm. Some products support PKCE, the code challenge and verifier mechanism, yet omit the value, and spec-following clients then refuse to connect.

*Token format.* MCP's example servers in TypeScript, Python and C# depend on signed JWT access tokens. A product that issues another format forces a different validation route, such as a vendor SDK or an introspection endpoint.

*Issuer in responses.* The product should include `iss` in its authorization responses. One that does must advertise `authorization_response_iss_parameter_supported`.

Metadata from a candidate that meets the two metadata-visible criteria includes these values:

```json
{
  "issuer": "https://auth.your-server.com",
  "code_challenge_methods_supported": ["S256"],
  "authorization_response_iss_parameter_supported": true
}
```